**Export > JSON config and Export > JSON config (redacted) in Claude Desktop**

**Export > JSON config** and **Export > JSON config (redacted)** are two commands in Claude Desktop's in-app configuration window. The first is for the workstation where the configuration was built. The second is for a device that an MDM profile or registry policy configures, and it requires Claude Desktop 4.23118.0 or later. The redacted file masks the values of API key, token, and header settings. Its URLs, arguments, and text fields can still hold other secrets, so check them before uploading or sharing the file.